**Session status came back as an object on self-hosted Managed Agents**

*My code treats session status as a string, always has. Today it got an object, and sending a message returned 400. What happened?*

Check whether the session's agent is paused. A self-hosted Claude Managed Agents server lets an agent be paused, and during the pause the `status` of that agent's open sessions is an object instead of a string. The field is named `Status` in the C# and Go SDKs.

A pause would explain the error too. While an agent is paused, new sessions, messages, and tool confirmations return a `400` error. Update the code that monitors sessions so that it handles both the string form and the object form of the status.